**What relayed GitHub traffic carries to Anthropic**

Relayed GitHub traffic is what Claude Code's self-hosted Agent Proxy sends to Anthropic in sessions using Anthropic-managed git. Anthropic receives each request with its cookies, its query string tokens, and its body, and it receives GitHub's response too. The proxy first removes `Authorization`, `Proxy-Authorization`, and any headers you strip. As a result, a token a tool sends to GitHub in `Authorization` goes unused, while a token in the query string or body does reach Anthropic.